When the merchant agent from anthropics/commerce-agents runs on the Claude Agent SDK, its tool calls have to cross from the Claude Code CLI, which the SDK launches, back into the host's own process. They travel as `mcp__merchant__*` calls to an MCP server running inside that process on top of `MerchantToolExecutor`. The backend is a mock by default (`MockRetailMerchant`), replaced in production by the deployer's `MerchantBackend`. Options come from `make_options()` and each turn is sent and gathered by `run_turn()`, both in `agent.py`. The server itself is `merchant_tools.py` in the `merchant_agent_sdk` package.